Getting arguments, file contents and shell output into a legacy `commands/` file takes three kinds of markers, per the create-cowork-plugin skill for Cowork plugins from Anthropic. Arguments arrive either whole, as one string in `$ARGUMENTS`, or one by one in `$1`, `$2`, `$3`. File contents are pulled into the command context by prefixing a path with `@`:

```markdown
Review @$1 for security vulnerabilities including:
```

Dynamic context comes from running bash inline, as in `` !`git diff --name-only` ``, which is the `!` backtick syntax.